A freelance translator has a coding agent define her glossary assistant on Claude Managed Agents. The coding agent runs the sync, sees a list of planned changes, and is returned to its shell without any question being asked.

`ant apply`, the Anthropic CLI command that syncs resource files (`ant` 2.18.0 or later), needs a terminal for its yes/no/details prompt. Without one, as in a coding agent's shell, it prints the plan and exits, changing nothing. It applies only with `--yes`.

That flag is the translator's approval, not the coding agent's. The agent shows her the dry-run plan first and adds `--yes` once she says go ahead:

```sh
ant apply --dry-run -v agents/glossary.md
# after her approval:
ant apply --yes agents/glossary.md
```

If the plan would create or change anything the coding agent did not write, it stops and asks. It never adds `--force` or `--prune` on its own.